The telemetry destination methods under `beta` still exist in upgraded versions of the Anthropic SDK and CLI, but they no longer send the `anthropic-beta: telemetry-destinations-2026-08-11` header. They therefore return only the new field names, such as `delivery_health.traces.last_error`. To migrate, upgrade the SDK or CLI and move the calls out of `beta`. This Python SDK call outside `beta` creates a destination, which is an OTLP endpoint that receives OpenTelemetry spans from the Claude API:

```python
client = anthropic.Anthropic()

destination = client.organization.telemetry_destinations.create(
    endpoint_url="https://gateway.example.com/otlp",
    headers={"authorization": "Bearer YOUR_OBSERVABILITY_API_KEY"},
    traces={"content_mode": "metadata_only"},
    workspaces={"type": "all"},
)
```